**Create Environment on three platforms**

Create Environment (`POST /v1/environments`, beta) is shown with one identical JSON body on the Claude API, Claude Platform on AWS and Google Cloud (Anthropic managed). The differences lie elsewhere. The Claude API example calls `api.anthropic.com` with an API key as a bearer token and names no workspace. The AWS example calls `aws-external-anthropic.$AWS_REGION.api.aws`, signs with SigV4 and sends an `anthropic-workspace-id` header. The Google Cloud example calls `claude.googleapis.com` with a gcloud access token and puts the workspace ID in the URL path.